Two tools, `run_security_scan` and `run_changes_security_scan`, make up the tool list of a Claude marketplace plugin built for finding security vulnerabilities with Black Duck Signal's AI-powered analysis. Scanning with this plugin sends the scanned source content to Black Duck's remote analysis endpoint, where it is processed. Both tool names belong to the Black Duck Security Scanner plugin.